**Q: We're on the Enterprise plan with no OpenTelemetry setup. Can I pull daily plugin numbers, ideally by team, and does it include Cowork?**

The Analytics API does this on the Enterprise plan, from Anthropic's records and without an exporter:

```text
GET /v1/organizations/analytics/plugins
```

It returns install and invocation counts per plugin and per day, across both Claude Code and Cowork. You can group the results by user, by RBAC group, or by product. Plugin activity that reaches Anthropic without a plugin name is rolled into a single aggregate `third-party` row, so those plugins can't be told apart there. The request needs an API key with the `read:analytics` scope.